**When a document comment could trigger a deletion**

An architecture firm's agent reads project notes through an MCP server, and subcontractors can write in those notes. The same server offers tools that archive and delete drawings. The developer asks what stops a sentence in a note from setting off a deletion.

In Claude Managed Agents (beta), MCP results and repository files count as untrusted input, meaning text outsiders can write. When an agent reads them and also holds MCP tools that write, two measures apply. Enable only the tools the agent needs, since an MCP toolset enables everything by default. Then put `always_ask`, the policy that holds a call for approval, on a writing tool in either of two cases: its changes cannot be undone, or text in a tool result should not be enough to make it run. The delete tool meets both and gets:

```python
"permission_policy": {"type": "always_ask"}
```